**Out of space for Claude Code's temp directory**

A full volume or an exhausted disk quota keeps Claude Code from making its temp directory at startup on macOS and Linux, and the remedy depends on which limit you hit. With a full volume, clear space on the volume the message identifies, or move the temp location to a different volume through `CLAUDE_CODE_TMPDIR`; this case reads `could not be created` followed by `is full (ENOSPC)`. With a spent quota, remove your own unneeded files from that volume; the wording is `your disk quota on the volume holding /tmp is used up (EDQUOT)`.